A brand protection manager at an outdoor-gear company has a folder of customer emails meant for a competitor, photos of lookalike packaging, and a question about how strong his own brand name is. Three of the trademark confusion factors in the `infringement-triage` skill, part of the ip-legal plugin in Anthropic's claude-for-legal repository, show where each item belongs.

Strength of the senior mark is graded as fanciful, arbitrary, suggestive, descriptive with secondary meaning, or generic. His brand name would be placed among those categories.

Intent is looked for in evidence of copying, knock-off trade dress or a near-miss mark. The packaging photos fit here.

Actual confusion draws on any evidence, such as surveys, misdirected inquiries or social media. The stray customer emails fit here.

The skill tells Claude to flag what cuts each way on every factor, without concluding that infringement occurred.